**Q: I've just started with the Agent SDK in Python and want to run a query inside a project someone else uploaded, without picking up that project's settings. What does the code look like?**

Pass `cwd` and `setting_sources=["user"]` to `ClaudeAgentOptions`, then iterate over `query` inside an async function:

```python
import asyncio

from claude_agent_sdk import ClaudeAgentOptions, query


async def main():
    async for message in query(
        prompt="What files are here?",
        options=ClaudeAgentOptions(
            cwd="/path/to/untrusted-project",
            # Skip the directory's settings, hooks, and .mcp.json servers
            setting_sources=["user"],
        ),
    ):
        print(message)


asyncio.run(main())
```

With this option, the session skips the directory's settings, hooks, and `.mcp.json` servers. The user-level hooks and MCP servers of the account running the process still run there. Claude can still read the files and be influenced by them, so add isolation technologies for untrusted contents.